An email draft that looks a little different once it opens in Mail can be corrected right there, because editing in the receiving app is always possible before sending or saving. Small differences arise because mobile apps on iOS may apply their own formatting. The version of iOS matters too, as certain features may vary from one version to another. Both points are worth keeping in mind when the iOS app features of Claude for iOS aren't working as expected.